A newsroom's staff tool runs a nightly job that checks who has joined the company's Claude organization and then adds each new editor to the right team. Until the job runs, new people lack their team's permissions.

Claude Enterprise's Admin API can attach the team at invitation time. `POST /v1/organizations/invites` takes an optional `rbac_group_ids` field, a list of group IDs that each start with `rbac_group_`. Those groups are assigned to the member when they accept the invite, which removes the need for the nightly job. In the Python SDK:

```python
client = anthropic.Anthropic()

invite = client.organization.invites.create(
    email="newhire@example.com",
    role="user",
    rbac_group_ids=["rbac_group_01UvWxYzAbCdEfGhIjKlMn"],
)
```

A non-empty list means that the Enterprise Admin API key needs the `write:rbac_groups` scope on top of `write:members`. The reason is that group assignment can grant the permissions attached to the group's roles.